Routing Rules is the Zoom Phone API group for directory backup routing rules. The Zoom plugin's `granular-scopes.md` reference in anthropics/knowledge-work-plugins maps its five endpoints to five granular OAuth scopes: `phone:read:list_routing_rules` to list rules, `phone:read:routing_rule` to get one, `phone:write:routing_rule` to add, `phone:update:routing_rule` to update and `phone:delete:routing_rule` to delete. Each is listed only with `:admin` or `:master` at the end, as in `phone:update:routing_rule:admin`.